**Tracking edits to a workspace**

An edit to an existing workspace, such as a change of its name or display color, is logged in the Claude Compliance API activity feed. To review those edits, filter the feed to the type that covers them:

```
GET /v1/compliance/activities?activity_types[]=platform_workspace_updated
```

The entries that come back follow the `PlatformWorkspaceUpdated` schema, and `platform_workspace_updated` is their `type`. Creating a workspace is logged separately, as `platform_workspace_created`.